**Q: Is there a switch that forces Claude Desktop to use the same SSH client for all hosts? And if I mistype the value, it just falls back to the default, right?**

A: The switch is `sshTransport`, available in Claude Desktop 1.52386.0 or later, but a typo doesn't give you the default. The values work as follows:

| Value | Client that connects |
| - | - |
| Unset or `auto` | The platform's default |
| `system-openssh` | The device's OpenSSH client |
| `builtin` | The app's built-in SSH client |
| Anything else | The app's built-in SSH client |

A misspelling such as `system-opensh` counts as "anything else", so SSH remote sessions would use the built-in client instead of OpenSSH. Check the spelling before you deploy the setting.